**Q: I heard the social studies observation sheet borrows its layout from the math one. Is that so, and does Claude add any notes beyond the documents?**

It does borrow it. In Anthropic's `k12-lesson-plan-creation` skill, the social studies observation template follows the layout in `references/math.md`, using a `fill_table` block with these headers:

```
[Student, Evidence of thinking, Instructional move]
```

The skill also tells Claude to add a brief note alongside the documents. That note covers two things: which source collection or collections likely hold the recommended sources, and any coherence flag about the prior knowledge that the lesson assumes.